**How often to re-warm, and what to do about long quiet periods**

An internal tool on the Claude Messages API might see one question every twenty minutes. A single `max_tokens: 0` warm-up at launch will not cover that pattern, since a cached prefix left unused past its lifetime expires. Two remedies exist. Under the default lifetime, repeat the warm-up request no more than 5 minutes apart. For gaps like this tool's, switch to the 1-hour cache duration, set with `"ttl": "1h"`. The limit behind both options is the prompt cache TTL, which governs pre-warmed entries too.